**`categories[].id` in the TypeScript Agent SDK's `getContextUsage()` response**

The `id` field is the identifier on a row of `categories`, the per-category token totals returned by `getContextUsage()` in the TypeScript Agent SDK. Values include `mcp_instructions`, `system_prompt`, `skills` and `messages`. It requires Agent SDK v0.3.304 or later. Match on `id` when you want one specific row, and match on the `kind` field when you want to group rows. A later Claude Code version can send a value that your installed types don't list, so handle any `id` you don't recognize as though it were absent.